Developers working through Amazon Bedrock or Google Cloud's Vertex AI had a route to a 1 million token context window outside Anthropic's own Claude Developer Platform. The Vertex AI availability was noted in an update on August 26, 2025, two weeks after the original August 12 announcement. On all three platforms the feature was a public beta of long context support for Claude Sonnet 4.